CMEK coverage on Claude Enterprise, meaning what a customer-managed encryption key protects, falls into three groups. The first is data encrypted with the customer's key, such as chat content. The second is features that turn off or change, such as response ratings. The third is data that stays under Anthropic's key, such as users' account data. Features that store data in the third group stay available, with one exception: the standalone Claude Design app is retired. Some of those features can be turned off in **Settings**.